After a configuration cleanup, a recipe-planning product finds that renewing its customers' Claude credentials fails with client errors. The developer wants to know whether everyone must reconnect.

With Linked billing in Claude Platform OAuth (beta), a token refresh at `auth.claude.com` that gets a `4xx` other than `429` or `invalid_grant` revoked nothing. Fix the cause and send the same refresh token again:

* `unauthorized_client`: read `error_description`, which usually names the cause, such as a missing default workspace or `offline_access` no longer on the app.
* `invalid_client`: the client assertion, the JWT that authenticates your app, failed. Check its claims.
* `invalid_scope`: the request sent a `scope` parameter, or `billing:attribution` is no longer on the app.
* Others, such as `invalid_request`: correct the request.

One case differs: if the operator service account was changed or archived, resending after `unauthorized_client` can't help.